**Marketplace install or direct use for development**

For development work, a plugin directory can be used directly by passing its path with the `--plugin-dir` option:

```bash
cc --plugin-dir /path/to/plugin-dev
```

For an ordinary installation, a marketplace command is used instead:

```bash
/plugin install plugin-dev@claude-code-marketplace
```

Both commands come from the README of plugin-dev, the Anthropic toolkit that helps developers build Claude Code plugins, and the marketplace it names is claude-code-marketplace.